A phone-repair chain answers short customer questions with Claude Haiku 5.5 and is franchising worldwide. Its developer wants to order the language testing backlog by expected gap from English.

Anthropic's zero-shot results on Global-MMLU, a multilingual benchmark, give a starting order. Each figure is a percentage of Claude Haiku 5.5's own English score, measured with adaptive thinking at `max` effort:

| Score | Languages |
| --- | --- |
| 98.1% | Spanish, Portuguese (Brazil) |
| 97.7% | Italian, French, Chinese (Simplified) |
| 97.4% | German, Japanese |
| 97.1% | Indonesian |
| 97.0% | Korean |
| 96.6% | Arabic, Hindi |
| 95.4% | Bengali |
| 94.0% | Swahili |
| 87.0% | Yoruba |

Yoruba, Swahili and Bengali head the backlog. Neighbors less than about 1 percentage point apart are within measurement noise, so their order means little. The numbers compare languages within Haiku 5.5 and do not rank it against other models.